A database administrator wants to bundle her migration know-how, along with a sample SQL template, into a Claude Code plugin. The component for this is a skill. The plugin-structure skill from Anthropic's plugin-dev plugin says each skill lives in its own subdirectory of `skills/` with a `SKILL.md` file:

```markdown
---
name: Skill Name
description: When to use this skill
version: 1.0.0
---

Skill instructions and guidance...
```

The YAML frontmatter carries `name`, `description` (when to use the skill) and `version`, and the instructions follow. All `SKILL.md` files in skill subdirectories load automatically. A skill can also include scripts, references, examples or assets in subdirectories, which gives her template a home:

```
skills/
└── database-migrations/
    ├── SKILL.md
    └── examples/
        └── migration-template.sql
```